Asking explicitly for an action does not guarantee that the agent's tool call for it will go through in the Claude Managed Agents beta. The server rates certain calls high-risk regardless of who requests them, and it denies high-risk calls. Your `user.message` events count as intent and help in other cases, yet they cannot open up every call evaluated under the `auto` permission policy.